# Four mistaken assumptions about streamed server-side fallback

Server-side fallback is a beta feature of the Claude API and of Claude Models on Google Cloud (Anthropic managed), enabled with the beta header `server-side-fallback-2026-07-01`. Four assumptions lead to incorrect streaming clients.

**"After a refusal, my code has to send a second request."** With server-side fallback turned on, the retry happens on the API side. A request that one model refuses is tried again on another model within the same API call, and the client receives one response.

**"The model in `message_start` wrote the whole answer."** That value is where tracking begins. Whenever a content block of type `fallback` arrives, it marks a handover, and the client overwrites its stored model with that block's `to.model`. This applies to every such block in the stream.

**"`message_start` always repeats the model I asked for."** Two situations break this assumption. If the refusal happened before any output was produced, the first event already carries the fallback model's ID. The same is true when sticky routing applies. The client should read the model from the event instead of copying it from its own request.

**"Fallback means there is always an answer."** A refusal can still be the final result. The client learns this from the stop reason on the `message_delta` event. A value of `refusal` means that no model answered, so any text received so far should be thrown away.

The last case is easy to confuse with a handover, and the two call for opposite handling. At a handover, the fallback model picks up from the text already streamed, so what the user has seen remains on screen. Only the `refusal` stop reason requires the app to discard it.